Two engineers on a customer-survey summarizer each solved Claude refusals separately. One added the `fallbacks` parameter to requests. The other wrote a loop that resends a refused request to a second model, attaching the token that came back in `stop_details`. The pull request that merges their work puts both on the same retry.

The Claude Messages API doesn't permit that combination. The token is part of fallback credit, a beta feature (`fallback-credit-2026-07-01`) that lowers the cost of retrying a refusal on another model, and a retry that sends `fallback_credit_token` can't also set `fallbacks`.

If the team wants custom retry logic, it leaves `fallbacks` off the retry and sends the token with the beta on both requests. If it needs no custom logic, server-side fallback or client-side fallback is the better fit, since both apply the credit without the hand-written loop.